A lab manager fields help requests from four students whose setups each fail in a different way. The environment reference in the scvi-tools skill of Anthropic's Bio-Research plugin lists a cause and a solution for four common issues.

The first student sees `CUDA out of memory`. GPU memory is exhausted, and the fix is to reduce batch_size or use a smaller model. The second has `No GPU detected`, which the reference attributes to CUDA not being installed; the fix is to install a CUDA toolkit matching PyTorch. The third hits a `Version mismatch`, caused by an incompatibility between PyTorch and CUDA, and should reinstall PyTorch with the correct CUDA version. The fourth cannot import the package at all. The reference lists this as `Import error scvi`, traces it to missing dependencies, and solves it with one command:

```bash
pip install scvi-tools[all]
```